**Making a Claude Tag Bundle usable in all channels of a Slack workspace**

When a Claude Tag Bundle should be usable in every channel of a Slack workspace, it can be attached at the workspace level. That one attachment covers both the workspace and all of the channels in it. The workspace has to be set up already, and the attachment is made with the beta Attach Bundle endpoint of the Claude platform's organization API:

```
POST /v1/organizations/claude_tag/bundles/{bundle_id}/targets
```